**True or false: five beliefs about Claude's Usage and Cost Analytics API**

**"The report shows what my application spent."** False by default. The reports from `GET /v1/organizations/analytics/usage` and `GET /v1/organizations/analytics/cost` describe the entire organization, and that includes Claude Code and Console use. The figures should be tested against the code under review: the models ought to match, and the volume ought to be of a believable order of magnitude.

**"One API key for several projects is harmless to reporting."** False. A shared key mixes the projects' traffic, so no per-project read can be attributed, including the read meant to confirm savings after a change.

**"A `products[]` filter can hide real traffic."** True. The filter works on both endpoints and takes `messages_api`, `message_batches_api` or `managed_agents_api`. Only rows attributed to the named products survive. A row carrying no product is left out, just like a row attributed to a different one, so the filtered total needs an unfiltered total beside it.

**"Token charges are the only thing in the cost report."** False. With `group_by[]=cost_type`, charges for `web_search`, `code_execution` and `session_usage` appear as rows of their own. Grouping by `token_type` puts the cache split in dollars, and adding `service_tier` exposes the spend already going through batches, except in a Claude Enterprise organization, which cannot split by service tier.

**"Amazon Bedrock traffic is in there too."** Not a safe assumption. Bedrock, Vertex AI and Microsoft Foundry traffic is not listed for this API. When it doesn't appear in the reports of an organization the developer can access, the application's logged `usage` objects or the platform's billing view supply the profile.